**Q: I passed my scheduled Zoom meeting number to `get_recording_resource` and it can't find anything. The recording uses the same number as the meeting, doesn't it?**

Don't count on that. The troubleshooting guide in the Zoom plugin for Claude warns against assuming that a scheduled meeting number is the same identifier the recording flow uses on the Zoom MCP server.

When `get_recording_resource` cannot find its target, call `recordings_list` first. Then take the identifier returned by that live listing and pass it to `get_recording_resource`. The two tools require separate scopes: `cloud_recording:read:list_user_recordings` for `recordings_list` and `cloud_recording:read:content` for `get_recording_resource`, so a token running this sequence needs both.